A first-time parent opens a baby products app and writes, "I need to set up a nursery for under $900." Keyword search returns a pile of unrelated cribs. A week later the same parent emails support about a late parcel.

The Claude for commerce shopping agent, part of an open-source blueprint that you fork and adapt, covers both moments. It plans a coordinated set of items toward a goal, such as a room, a trip, or an event, and fits the plan to a budget. It searches the catalog, compares finalists, and turns a described need into a shortlist with a recommendation. Then it fills the cart and hands off to your checkout.

Questions about orders, delivery, returns, and policies are answered from your own order and policy systems. Whatever the customer asks it to remember is applied in later sessions.